Getting Zoom SDK events to C# code on Windows takes a bridge from `std::bind` to C# delegates, alongside native C++ classes that make the SDK calls and managed ref classes accessed through `^` handles. The Zoom plugin in Anthropic's knowledge-work-plugins repository, in its "SDK Wrappers and GUI Integration" guide, places all three in the middle C++/CLI wrapper layer, `zoom_sdk_dotnet_wrap.dll`.